Each quarter a brewery's IT generalist uploads seasonal artwork for the meeting-room displays, fixes entries that need correcting and clears out the previous batch. She wonders whether one permission handles all three jobs. The granular scopes reference in the Zoom plugin for Claude (anthropics/knowledge-work-plugins) assigns a different OAuth scope, or permission string, to each change in the Zoom Rooms background image library:

```
zoom_rooms:write:background_library_content:admin
zoom_rooms:update:background_library_content:admin
zoom_rooms:delete:background_library_content:admin
```

Adding background image library content uses the `write` scope, updating it uses the `update` scope and deleting it uses the `delete` scope. Here `write` is paired with the add endpoint only, so her quarterly routine calls for all three. That contrasts with Digital Signage content in the same reference, where one `write` scope is listed for adding, updating and deleting.